**Archive and restart: enforcing a new policy on live sessions**

Archiving a session and starting a replacement is the way to put a changed permission policy into force for work already underway in Claude Managed Agents on Amazon Bedrock (beta). An update to an agent doesn't reach sessions that already exist. The step applies to every existing session of the updated agent, and also to every existing session of a coordinator (a multiagent setup) that lists that agent.